The greenhouse-monitoring startup's lead developer has an agent that reorganizes sensor log files, and wants the C# application to be consulted when a tool call is held for a decision.

In Claude Managed Agents (beta), the agent toolset has a default permission policy, and `auto` is the setting under which a tool call can pause for approval. The Anthropic C# SDK sets it through `DefaultConfig`:

```csharp
var toolset = new BetaManagedAgentsAgentToolset20260401Params
{
    DefaultConfig = new() { PermissionPolicy = new BetaManagedAgentsAutoPolicy() },
};
```

The toolset then goes into `Tools` in `client.Beta.Agents.Create`. Choosing `auto` creates a duty: the loop that reads the session's event stream has to answer paused calls. It does so by sending a `BetaManagedAgentsUserToolConfirmationEventParams` with the `ToolUseID` and a `Result` of `"allow"` or `"deny"`, decided by a person or by the application's own rule. When nobody is watching the run, the answer should be deny; allowing every paused call is never appropriate.